Activity copies let a key restricted to one organization read events that the Compliance API Activity Feed records at the parent level. A sign-in, a sign-out, or one of certain setting changes is stored once for the parent organization, and the feed adds a copy for every linked organization it applies to. Two fields describe the copy: `id`, which is its own, and `organization_id`, which names the organization it was copied to.